The `allowed_callers` setting on the Claude Platform web fetch tool disables dynamic filtering when its value is `["direct"]`. Dynamic filtering, in which Claude filters fetched content with code, is why `web_fetch_20260209` and later versions are not eligible for Legacy ZDR or EFS ZDR by default. Apart from that, web fetch is eligible for Zero Data Retention (ZDR), with restrictions for Covered Models. In the Python SDK:

```python
tools=[
    {
        "type": "web_fetch_20260318",
        "name": "web_fetch",
        "allowed_callers": ["direct"],
    }
]
```